An HTTP 403 from a request to delete a Plugin's installation setting can be examined by reading `error.details.error_code` in the response body. For the Remove Plugin Installation Setting endpoint of the Plugins API, which serves Claude Enterprise organizations only, the general HTTP errors are possible as with any method. One specific code is also defined for status 403, and its value is `sandbox_egress_restricted`.